`BaseUrl` and `ExtraHeaders` carry over, together with the credential, when a `WithOptions` modifier passes no credential in the Anthropic C# SDK v13 (Claude API version `2026-10-21`). `WithOptions` produces a copy of the client, and the copy keeps these three settings from the original. That remains true when the modifier returns a new `ClientOptions`.